When to summarize, whether to stop afterward, and which prompt to summarize with are the three choices that the Claude Messages API offers for automatic compaction of long conversations. They map to the `trigger` object, the `pause_after_compaction` boolean (default `false`) and the `instructions` string (default `null`). A fourth parameter, the string `type`, identifies the strategy, is the only required one, and accepts only `"compact_20260112"`. All four belong to one entry of `context_management.edits`. The feature, threshold compaction, is in beta under the header `compact-2026-01-12`, and its smallest valid configuration is:

```python
context_management={"edits": [{"type": "compact_20260112"}]}
```